**Storing the credential before the tunnel stack starts**

The Docker Compose stack for a Claude Enterprise MCP tunnel needs its connect token on disk before launch, owned by user and group 65532 with mode 0400. In bash or zsh, work from the deployment directory, read the value without echoing it, and pipe it into place:

```bash
read -rs TOKEN
printf %s "$TOKEN" | sudo install -m 0400 -o 65532 -g 65532 /dev/stdin data/connect-token
sudo ls -l data/connect-token
```

A nonzero size and a current timestamp confirm the write. Then `docker compose up -d` starts the stack, and the file that carries the token is `data/connect-token`.